**Questions from a new MCP working group lead**

*Who leads the group that handles shared infrastructure?*
The Model Context Protocol (MCP) project has an Infrastructure Working Group for this purpose. Its charter's changelog opened on 2026-09-22 with an initial draft that named three Leads: Sambhav Kothari, Den Delimarsky, and David Soria Parra.

*Will I be able to invite contributors myself?*
That ability is one of the group's initial deliverables. Authorized leads of MCP working groups are to be able to invite contributors to the organization and to manage access for their own groups. The scope includes contributors who cannot yet open pull requests.

*Does self-service mean that approvals disappear?*
It does not. The group aims for maintainers and contributors to finish routine administrative tasks through self-service workflows, and project governance defines the approvals in those workflows. Governance decides who can do what, and the Infrastructure Working Group implements those decisions.

*Is help planned for setting up a group and its repositories?*
Automating group setup and routine repository administration is on the list of initial deliverables. So is providing shared workflows for hosting, deployment, DNS, and supporting resources. Each group keeps responsibility for its own work and services.

*Where should a contributor look to see what this work builds on?*
The starting points are the GitHub repository `modelcontextprotocol/access` and the repositories of the existing services. The charter says that initial work should build on them.